A solo developer left Claude auditing his home-automation hub and comes back wanting to know whether the job is finished, where the output lives, and whether anything left his machine.

The Early Reachability Audit, stage 2 of the attack-surface-analysis skill in the Claude Security plugin for Claude Code, ends with a checklist covering these points. The pin from the starting instructions must be recorded with the results. Three outputs must be written on local disk only, in the layout that the skill's SKILL.md gives: `findings/`, `inventory.md` and `handoff.md`, the last prepared for stage 3. The report itself is given as the final message. The checklist also requires that no network access occurred and that nothing was published, reported or sent to anyone on the user's behalf. He can read the final message first, then open those local files to check the details.